A team building a code-review bot pastes its house style rules into the opening message of every run. The team would rather write a rule down once, before the agent starts working, and have it persist.

Memory stores in Claude Managed Agents (beta) fit this. A memory store holds text that survives across sessions, and it can be seeded directly through the API before any session runs. Each entry, called a memory, is added with `POST /v1/memory_stores/{memory_store_id}/memories`, supplying a `path` that says where it lives and the `content` to save. With the Python SDK and an existing store named `store`:

```python
mem = client.beta.memory_stores.memories.create(
    store.id,
    path="/preferences/formatting.md",
    content="Always use tabs, not spaces.",
)
```

The store ID is the first argument. The returned `mem` object has an `id` that later calls use to read, update or delete the entry.